**No MCP tools in my sandbox. Can I get Claude docs as plain text from a shell?**

Yes. Claude Platform documentation URLs on platform.claude.com that end in `.md` return Markdown, so `curl` or a web fetch tool can read them:

```bash
curl https://platform.claude.com/docs/en/release-notes/overview.md
```

Direct fetching is the fallback method. The recommended way is the Claude Platform docs MCP server, which has tools such as `search_docs` and `get_doc`. Switch to fetching in two cases: when that server's tools aren't available, as in your sandbox, or when a call to one of them fails. Attempt the request before concluding that it's blocked.